**Case study: a test-fixing bot that developers wait on**

A team runs a bot that repairs failing builds while an engineer watches. It uses Claude Opus 5.5 at `high` effort, where effort is the setting that trades cost for intelligence. The team wants a higher solve rate and lists three routes, using Anthropic's internal agentic-coding benchmark (370 repository tasks) as a first estimate. The starting point there is 88.4% at $1.38 USD per attempt, from five attempts per task.

*Raise effort.* Claude Opus 5.5 alone at `xhigh` reached 91.1% at $4.11, about three times the spend for 2.7 points. That result is a single attempt per task, with 369 tasks scored because one failed a setup check.

*Add an advisor.* In this design Opus 5.5 remains the executor at `high` and consults a second model, the released Claude Fable 5.1. The pairing scored 90.1% at $2.92. Measured against Opus 5.5 at its default, `medium`, it delivered 3.5 points for about 3.5 times the money. It also adds waiting time: about one or two frontier-model calls per task, each on the critical path. This pairing received 1.35 consultations per attempt out of 1.39 requested.

*Change model.* Claude Fable 5.2 alone scored 88.9% at `low` for $1.05 and 93.5% at `high` for $5.39. It ran once per task at each of `low`, `medium`, and `high`. Its `medium` run was pricier than Opus 5.5's default, which cost under two thirds as much per attempt.

Because a person is waiting, the team sets the advisor aside. It schedules trials of Claude Fable 5.2 at `low` and `high` on its own failing builds, since both published figures are single runs.